**`otlpAuthMode` set to `inference-credential`**

`otlpAuthMode` is a key in Claude Desktop on third-party (3P) for sending a credential to the OpenTelemetry collector that receives the telemetry export. With the value `inference-credential`, the app sends the user's own inference bearer token as that credential. This mode suits only a collector that the organization operates itself.

```json
{
  "otlpAuthMode": "inference-credential"
}
```